**I'm writing typed models for hook content blocks. What can I mark non-nullable?**

Only four fields. In the content blocks that Inference hooks send to a Claude Enterprise organization's AI security server, these are never `null`: `type` on any block, `text` on a `text` block, and `content` and `is_error` on a `tool_result` block. Make the others nullable, because they can be `null` when the value isn't known. Watch the `text` name in particular: an image arrives as an `attachment` block whose `file_name` and `text` are both `null`. The `tool_info` object on `tool_use` works differently, since it is left out except on tool call frames and is never `null`.